A solid red image in a `PixelFormats.Bgr24` `WriteableBitmap` comes from the byte values 0, 0, 255, because the three bytes of each pixel run blue first, then green, then red. With `backBuffer` pointing at the bitmap's `BackBuffer` and `stride` set to `BackBufferStride`, the pixel at column `x` and row `y` is located this way:

```csharp
byte* pixel = backBuffer + y * stride + x * 3;
```

The Zoom plugin's WPF guide for the Zoom Video SDK, in Anthropic's knowledge-work-plugins GitHub repository, loops over every pixel like this in `CreateErrorBitmapSource`.